**Reaching Slack, Gmail, Drive, Asana or GitHub from the desktop app**

To let Claude work with tools such as Slack, Gmail, Drive, Asana, or GitHub, a user authenticates the matching MCP connector, the link between the app and Claude. This is how apps are connected in Claude Cowork, and it is the first of the setup actions in Anthropic's product guide. When a task implies a particular connector, a suggestion for it comes from Claude Cowork itself.